**Where the AWS region goes when streaming a Managed Agents session**

A team that uses Managed Agents (beta) through Claude Platform on AWS writes its region into the hostname, between `aws-external-anthropic.` and `.api.aws`. The path after the host, `/v1/sessions/$SESSION_ID/events/stream`, matches the one used on the Claude API at `api.anthropic.com`. Joined together they form `https://aws-external-anthropic.$AWS_REGION.api.aws/v1/sessions/$SESSION_ID/events/stream`, the AWS address of the Stream Events endpoint that delivers a session's events.